Do you know which keys the field should hold? That question decides the repair when the Claude API returns an object with nothing inside it. If the answer is yes, spell those keys out in the schema. If the answer is no, as with survey questions that change from form to form, change the field to an array. Claude structured outputs treats this topic as objects with arbitrary keys.